# Structured outputs and tools in the Anthropic PHP SDK: three stages

Support for structured outputs, in which a request specifies a format for Claude's message, reached the Anthropic PHP SDK (anthropic-sdk-php) in three releases between November 2025 and March 2026. Tool and thinking features developed over the same period.

The first stage was version 0.4.0, dated 2025-11-24, which supported structured outputs as a beta. That release was broad. It brought the Claude Opus 4.5 and Claude Sonnet 4.5 models, Effort, advanced tool use features, autocompaction, Computer Use v5 and Agent Skills. Context management arrived too, including the ability to clear thinking. On the tool side, 0.4.0 supported documents in tool results and the `web_fetch_20250910` tool.

The second stage came on 2026-01-30 with 0.5.0, which added support for Structured Outputs in the Messages API. This release also changed where the format travels: the SDK migrated to sending the message format in `output_config` rather than `output_format`. Code written in the 0.4.0 period that refers to `output_format` reflects the earlier arrangement.

Version 0.7.0, released on 2026-03-16, was the third stage. It added structured output helpers for messages, and it introduced a tool runner in beta. The thinking display setting (thinking-display-setting) became generally available in the same release.

The distinction between the second and third stages matters when reading older projects. An application on 0.5.0 or 0.6.0 had Messages API support for Structured Outputs, but the helpers and the beta tool runner did not appear until 0.7.0.